While reviewing a teammate's workflow file, Tomás notices that nothing in it says which web address Claude Code should call on Amazon Bedrock. He wonders whether a line is missing, and how he would point the calls somewhere else if his team ever needed to.

Nothing is missing. The Claude Code Base Action (`anthropics/claude-code-base-action`), which runs Claude Code in GitHub Actions, builds the Bedrock API endpoint URL automatically from the `AWS_REGION` environment variable. With the region `us-west-2`, the address comes out as:

```
https://bedrock-runtime.us-west-2.amazonaws.com
```

To replace the constructed address with one of his own choosing, Tomás sets the `ANTHROPIC_BEDROCK_BASE_URL` environment variable, which overrides the Bedrock API endpoint URL. When that variable is left unset, the region alone determines where the requests go.